**Changing a session's agent mid-workflow**

Suppose you want to change the agent on a Claude Managed Agents session (beta) that has dynamic workflow runs under way. Every run has to be over first. You can request that the agent stop them, or watch for each one's `workflow_run.status_ended` event. Sending an interrupt won't get you there, because runs stay open through an interrupt, and a paused run blocks the change just as a working one does. Until the last run ends, updating the session's `agent` through `sessions.update()` fails with a 400 and `workflow_run_open`.